**My editor's autocomplete offers a method with a trailing underscore when I go to send a session event from Ruby. Looks like a typo. Should I trust it, and can the call be traced?**

Trust it. In the Anthropic Ruby SDK, the method for sending session events is `client.beta.sessions.events.send_`, and the final underscore is part of the name. The path runs through the client's `beta` namespace, then `sessions`, then `events`.

To connect the call to your application's OpenTelemetry trace, place it inside a span of your own, opened with your tracer's `in_span` method:

```ruby
tracer.in_span("summarize_issues") do
  # call client.beta.sessions.events.send_ here
end
```

With that placement, the `summarize_issues` span contains the SDK span, and the SDK span contains the API span.